**Auto permission mode and the Gmail connector**

**Auto** is one of the **Permission mode** options in Claude's message box. In Auto, Claude can use a Gmail connector tool set to **Needs approval**, the starting setting for tools that make changes, without asking you, unless an automated check flags the action as risky. That check can miss risky actions. Selecting **Skip all approvals** in Cowork removes the check too.